A `404` comes back when Kenji, a systems administrator at a university, tries to turn down his colleagues' request for a connector. He has compared the URL character by character and found no typo, and he starts to doubt that the path exists.

The thing to check is a header. The Deny Connector Request endpoint of the Claude API, `POST /v1/organizations/connector_requests/{directory_connector_id}/deny`, requires this on every request:

```
anthropic-beta: ce-connectors-2026-09-16
```

Without it, the response is `404`, exactly as if the endpoint did not exist, so the status alone does not point to the missing header. Kenji adds it and sends the call with an Admin API key that has the `write:connector_requests` scope. The beta Connectors API works for Claude Enterprise organizations only, not for Claude Platform (Claude Console) organizations or those with HIPAA readiness enabled.